**Request to the AWS administrator: a role for our scheduled agent**

Hi Tomás,

We want a Claude Managed Agents agent to run on a timetable using a scheduled deployment, a beta feature that starts sessions on a cron schedule. We are on Claude Platform on AWS, where each run creates its session as an IAM role in our account, so I need your help first.

The agent has to name that role in its `execution_identity` field, in this shape:

```json
{"type": "aws_role", "role_arn": "arn:aws:iam::123456789012:role/example-role"}
```

Order matters. The role can be set only at the moment the agent is created, and the Claude Console cannot set it. Our current agent has none, so creating a deployment for it would return a 400 error. I will create a second agent once the role exists.

Could you do the following?

1. **Create the role in the same AWS account.** It must be in the same account, so please do not place it elsewhere.
2. **Write its trust policy.** A trust policy says who may assume a role. This one must allow the service principal `aws-external-anthropic.amazonaws.com` two actions, `sts:AssumeRole` and `sts:SetSourceIdentity`.
3. **Give the role its permissions.** It needs `aws-external-anthropic:CreateSession`, `sts:GetWebIdentityToken` and `sts:TagGetWebIdentityToken`.
4. **Grant me `iam:PassRole` on the role.** I am the IAM principal who will set it on the agent, and that step requires this permission. None of the managed policies includes `iam:PassRole`, so attaching one of them will not cover it.

Send me the role ARN when it is ready and I will create the agent and then the deployment.

Thanks,
Ines